The Claude Code sandbox, from version 2.1.325, refuses sandboxed writes to `.claude` settings, skills, agents, commands and hooks in added directories. It already refused those writes in the launch folder, and the release brought added directories in line. The same version added a note for Claude that appears when a sandboxed `git checkout`, `git stash` or autostash pull cannot update protected files such as those in `.claude`.